# Claude Mythos 5.2: rules it shares with Claude Fable 5.2

Claude Mythos 5.2 (`claude-mythos-5-2`) has the same capabilities as Claude Fable 5.2 and is available to organizations verified through Anthropic's verification programs. A team arriving from Claude Mythos 5.1 meets several rules that bind both 5.2 models alike.

**Computer use.** Both models support computer use through the `computer_toolset_20260801` toolset, which Claude Fable 5.1 accepts too. Claude Fable 5.1 additionally takes the earlier `computer_20251124` tool with the `computer-use-2025-11-24` beta header, but declaring that tool to either 5.2 model produces a 400 `invalid_request_error`. Amazon Bedrock is the single exception. Both models accept the earlier tool there, and a caller of the InvokeModel API includes this in the request body:

```json
{"anthropic_beta": ["computer-use-2025-11-24"]}
```

**Advisor pairing.** The advisor tool (beta) pairs an executor model with an advisor model, and the advisor must be at least as capable as the executor. An executor on either 5.2 model accepts only `claude-fable-5-2` or `claude-mythos-5-2` as the `model` in the advisor tool definition. Leaving Claude Mythos 5.1 or Claude Fable 5.1 in that role returns a 400 `invalid_request_error`. Executor and advisor are therefore upgraded together, and in new conversations, because the advisor's `model` is part of `tools`.

**Structured outputs.** Strict tool use (`strict: true`) and JSON outputs are the two kinds of structured outputs. Neither is available for Claude Mythos 5.2 or Claude Fable 5.2 in an organization with customer-managed encryption keys. Code in such an organization omits `strict` and validates tool input itself.

**Fast mode.** Messages API requests to Claude Mythos 5.2 can use fast mode, as requests to Claude Fable 5.2 can. Confirm that your platform offers it for Claude Mythos 5.2 specifically before depending on it.